Tomasz, a data engineer, has a Claude Code subagent (a specialized assistant with its own tool access) that needs a shell to run database queries. His dilemma is that listing the shell in the subagent's tools allows dangerous commands too, while leaving it out makes the subagent useless.

The `tools` frontmatter field chooses which tools a subagent gets. When finer control is needed than `tools` provides, the answer is a `PreToolUse` hook, which runs a validation command before a tool call and can block it. Tomasz keeps `tools: Bash` and adds a `PreToolUse` hook with `matcher: "Bash"` that points at a script. The script inspects each command and exits with code 2 to block the ones he rejects.

The `db-reader` example uses this pattern to block SQL write keywords. Its hook lets other writes through, so it should connect with a read-only database user.